**I've always assumed stripping personal data out of prompts is harmless to answer quality. Did ASAPP find that too?**

No, ASAPP found the opposite. With its initial AI provider, before it moved to Claude, the customer service AI company used redaction: removing sensitive information from requests and reinserting it into responses. Michael Griffiths, Senior Director, Data Science at ASAPP, said in Anthropic's case study: "This redaction process introduced errors that impacted the quality of our AI interactions." He added, "The modified text made it harder for the AI to reason correctly and generate appropriate responses." The case study notes that the problem was particularly acute in customer service, where accurate handling of personal information is crucial.